**Q: Which color conversion standard and coefficients does the Zoom plugin's Qt renderer use, and what stops the values from going out of range?**

The `convertYUV420ToRGB` function in the Zoom plugin's SDK wrappers guide uses ITU-R BT.601 conversion. With 128 already subtracted from U and V, red is Y + 1.402·V, green is Y − 0.344·U − 0.714·V, and blue is Y + 1.772·U. Each result is cast to `int` and clamped to the range 0–255 with `qBound`. The three channels are then combined by `qRgb` and written to the output `QImage` with `setPixel`.

```cpp
// ITU-R BT.601 conversion
int R = qBound(0, (int)(Y + 1.402 * V), 255);
int G = qBound(0, (int)(Y - 0.344 * U - 0.714 * V), 255);
int B = qBound(0, (int)(Y + 1.772 * U), 255);

image.setPixel(x, y, qRgb(R, G, B));
```